Nadia, a novelist on the Max plan, had a months-old conversation with Claude Haiku 4.5 about her manuscript's timeline. In November 2026 she wanted to pick it up again and wondered which model would answer, now that Haiku 4.5 was missing from her list of choices.

Claude Haiku 5.5 will respond. On October 29, 2026, Anthropic removed Haiku 4.5 from the model selector in chat, Claude Cowork, and Claude Design on the Free, Pro, and Max plans. On those plans, an old Haiku 4.5 chat that is continued after that date gets its replies from Haiku 5.5. Nadia is not locked in. She can switch to a different model at any time by clicking the model name next to the send button and choosing one, or clicking "More models." The new choice applies from Claude's next response.